A business journalist writing about legal software wants to know which AI model does the reasoning behind one popular tool for company lawyers, and what the vendor adds on top. For GC AI, the answer is Claude. GC AI builds on the Claude Platform, and Claude powers the intelligence layer within GC AI's proprietary legal workflows. GC AI supplies the surrounding structure: those workflows combine company-specific playbooks, the institutional knowledge of the legal department, and a privileged setup made for in-house teams. Together they generate research, contract summaries, issue spotting, and draft responses to internal legal questions. Anthropic's customer case study describes this arrangement, with the model working inside workflows that GC AI designed for company legal departments.